Three credentials can authenticate a plain HTTP request for schema-following JSON from Claude. A developer signed in through the `ant` CLI sends that session's access token. CI jobs and similar workloads take their token from Workload Identity Federation. Holders of a Developer API key may send the key in place of the token. The CLI sign-in form uses the headers below on a JSON outputs (`output_config.format`) request to `https://api.anthropic.com/v1/messages`.

```bash
-H "content-type: application/json" \
-H "anthropic-version: 2026-10-21" \
-H "Authorization: Bearer $(ant auth print-credentials --access-token)"
```